**What `--profile` does to custom authentication headers**

An earlier teammate on a recycling-pickup scheduler set `ANTHROPIC_CUSTOM_HEADERS`, the variable that adds custom headers to `ant` CLI requests, and included an `Authorization` line in it. Luca now wants to run a command under his own named profile and wonders whether that line will travel with the request.

With the latest version of `ant`, it won't, provided he doesn't pipe a key or token to the command:

```bash
ant --profile work models list
```

A request made with `--profile` drops any `Authorization` or `X-Api-Key` line in `ANTHROPIC_CUSTOM_HEADERS`. It also ignores `ANTHROPIC_API_KEY` and `ANTHROPIC_AUTH_TOKEN`. Luca can therefore use the `work` profile in this shell without editing any of the three variables. The reverse also holds: anyone counting on one of those two header lines to authenticate a `--profile` request will find it removed.